Claude Sonnet 3.7 and Claude Haiku 3 were the main models that Grafana Labs chose for Grafana Assistant, its multi-agent observability assistant. Maurice Rochau, Senior Product Manager at Grafana Labs, explained the split: "With Claude Sonnet 3.7, we tackle more technically complex tasks while Haiku 3 handles simpler summarization tasks." At the time of Anthropic's case study on Grafana, the Sonnet model was described as soon to move to version 4.